**Q: Which fields hold the actual numbers in a Claude Enterprise usage report row? I don't see one single input token count.**

Input is split up. Each row in `results` from the Claude API's `GET /v1/organizations/analytics/usage_report` reports:

- `uncached_input_tokens`: uncached input tokens processed.
- `cache_read_input_tokens`: input tokens read from the cache.
- `cache_creation`: an object with input tokens for cache creation.
- `output_tokens`: output tokens generated.
- `requests`: the number of API requests in the row's scope, which can be null.

For sandbox or code-execution events, `requests` counts execution spans rather than HTTP requests, and those rows show `product: null`. The endpoint is a legacy report for Claude Enterprise plans, needing a `read:analytics` key. New integrations should use `GET /v1/organizations/analytics/usage`.